**The MCP tunnel `setup` component on Docker Compose, with a setup token**

The `setup` component of a Claude Enterprise MCP tunnel writes its certificate authority (CA) and the proxy's server certificate to `data/`, and it keeps a CA that it finds there. When correcting a domain or ID with a setup token, run it from the deployment directory and paste the token at the prompt:

```bash
(
  printf 'Setup token: '; read -rs API_TOKEN; echo
  export API_TOKEN
  docker compose run --rm -T -e API_TOKEN setup </dev/null
)
```

The log ends with `init completed successfully`. Research preview tunnels need release 3.0.0 or later.